**How to handle a length limit error in Claude**

When a message is longer than the maximum input that Claude allows, Claude shows this text: "Your message will exceed the length limit for this chat. Try attaching fewer or smaller files or starting a new conversation." The message needs to be shortened before it is sent.

**First, know what Claude already does for you.** If you are on a paid plan and code execution is enabled, Claude summarizes the earlier part of a long conversation as it nears its context limit. This happens automatically, and it is the reason most such users seldom see a length error in normal use. Summarization does not discard anything from your chat: the full history is preserved, and Claude can still reference it afterward.

**Next, look at what you are sending.** The error can still occur in rare cases even with automatic summarization. One such case is a very large first message, for example a new chat opened with several long reports attached.

**Then apply one of these remedies.**

1. Divide the content into smaller chunks and have Claude process each one separately. With the reports, that could mean sending one at a time.
2. Summarize the material, or extract its key sections, before you send it.
3. Use Claude first to identify which portions of your content are most relevant.
4. Start a new conversation.

The error text itself also suggests attaching fewer files or smaller ones, which is a direct way to reduce the size of the message.